**Q: How does the Linear bridge know which agent and environment to use? And what if the lockfile doesn't list one of them?**

In the Linear × Claude Managed Agents quickstart from anthropics/claude-quickstarts, that lookup is the job of `src/resources.ts`. It reads the agent ID and the environment ID from `claude-lock.json`, the lockfile that `ant apply` writes after it creates the two resources from `agents/linear-assistant.md` and `environments/linear-assistant.yaml`. Where the lockfile has no entry, `src/resources.ts` falls back to `CLAUDE_*_ID`. The lockfile therefore comes first, and the `CLAUDE_*_ID` values are used only for an ID that the lockfile lacks.